`BetaMessageStream` objects come out of the loop when the tool runner in Claude's Python SDK is created with `stream=True`. The runner is the beta helper that executes your tools automatically. Each object offers two things: its events, read with `for event in message_stream:`, and the accumulated message, returned by `message_stream.get_final_message()`.

```python
# runner was created with stream=True
for message_stream in runner:
    for event in message_stream:
        print("event:", event)
    print("message:", message_stream.get_final_message())
```